`Rename-Item -NewName claude.exe` is the last step of the PowerShell pipeline that restores Claude Code when a failed update on Windows leaves `claude.exe` missing. The pipeline picks the newest `claude.exe.old.*` backup and renames it:

```powershell
Get-ChildItem "$env:USERPROFILE\.local\bin\claude.exe.old.*" | Sort-Object Name | Select-Object -Last 1 | Rename-Item -NewName claude.exe
```

Run `claude --version` next, and a restored executable prints a version number. If no backup file exists, or `claude` still fails after the rename, reinstall with `irm https://claude.ai/install.ps1 | iex`.